A session's list cost in Claude Managed Agents has three components: model tokens at the list price of each model that served them, web searches at $10 per 1,000, and session running time at $0.08/hour. The session budget, a hard spend cap, is compared with this sum. List cost differs from the contracted price. An account with negotiated discounts still reaches its cap when the list-price total does, although the billed spend may be lower.